**The web lifecycle of Zoom Virtual Agent**

The Zoom plugin is a partner-built Claude plugin in the anthropics/knowledge-work-plugins GitHub repository. Its purpose is to help with planning, building and debugging Zoom integrations. Among its skills is one named virtual-agent, which includes a web reference page titled "Lifecycle and Events (Web)". That page describes the order in which a web page works with Zoom Virtual Agent, along with the events and methods involved.

According to the skill, the lifecycle has six steps. The page first injects the script with an API key and env. It then waits for readiness, registers event listeners, and executes control calls. After that it may refresh user variables, and it finishes by removing its listeners during page teardown.

The second step can be done in either of two ways. A page can wait for `zoomCampaignSdk:ready`, or it can use `waitForReady()`. Whichever it chooses, the wait comes after the script has been injected with the API key and env, and before any event listeners are registered or control calls are made.

Only one of the six steps is marked optional. This is the fifth, in which `updateUserContext()` refreshes user variables. The skill places it after the control calls, so in the listed order the page has already waited for readiness, registered its listeners and made its control calls by the time it refreshes those variables. An integration that skips the refresh goes from its control calls on to the removal of listeners at teardown.